# Support, warranties and notice in the Claude for Financial Advisors contributor agreement

Claude for Financial Advisors is an Anthropic plugin of ready-to-run Claude Cowork workflows for financial advisors. Its GitHub repository, anthropics/claude-for-financial-advisors, contains a file named CLA.md, the Individual Contributor License Agreement v2.2, which sets the terms between a contributor and Anthropic, PBC. In that agreement a "Contribution" is an original work of authorship, including modifications or additions to an existing work, that a contributor intentionally submits to Anthropic, PBC for inclusion in, or documentation of, the products it owns or manages.

Section 6, titled Support and Warranties, leaves support to the contributor's choice. Nobody who contributes is expected to support a Contribution beyond the extent they wish to, and the agreement names three options: support at no cost, support for a fee, or no support.

Section 6 also disclaims warranties. Contributions are provided on an "AS IS" basis, without warranties or conditions of any kind, whether express or implied. Two exceptions apply: where applicable law requires otherwise, and where something else has been agreed to in writing. Four kinds of warranty or condition are named, without limitation: title, non-infringement, merchantability, and fitness for a particular purpose.

Section 8, titled Notification, adds an obligation. Elsewhere in the agreement a contributor makes representations, such as being legally entitled to grant the license (Section 4) and each Contribution being their original creation (Section 5). Under Section 8, the contributor agrees to tell Anthropic, PBC about any facts or circumstances they become aware of that would make those representations inaccurate in any respect.

The repository's README describes the project as a reference implementation that is not actively maintained or monitored and is not accepting contributions.